A sales director is known for two-line answers, and her team would notice at once if she sent a polished paragraph. She wants drafts she can glance at, tweak and send. When asking Claude Cowork for a message sweep, the topic-grouped roundup of unread Slack, Teams and Gmail messages sorted into needs a reply, needs reading and FYI, she should put a length limit in the prompt:

```
Draft a reply for everything in the first bucket and keep each to three sentences or fewer.
```

The first bucket is the set of topics that need a reply from her. "Three sentences or fewer" keeps those drafts in her voice for a quick edit-and-send, rather than producing a paragraph she would never write herself.